**Worked example: API credits and usage tier for a Claude Team plan**

A developer on Claude Ultra has linked a Claude Console organization and receives $200 USD in Claude API credits each billing cycle. Because that amount is not over $200 USD, linking guaranteed the organization at least the Start usage tier. A usage tier is the organization's level for Claude Platform rate limits and spend limits.

**The upgrade.** The developer moves to a Team plan. The Ultra link ends, and credits for the team are not yet claimable. After the Team plan has been active for 7 days, a Team owner claims them.

**First credit.** Team credits are $20 USD per Standard seat and $100 USD per Premium seat, pooled. With three Standard and two Premium seats, the pool is 3 × $20 + 2 × $100 = $260 USD. Monthly credits over $200 USD lift the linked organization to at least the Build tier. Spending those credits will not help it climb further, because included credits are excluded from progress toward a higher tier.

**Adding a seat.** Midway through the billing month, the team adds a Premium seat. The current credit is unchanged, and the next one is $360 USD.

**Growing past the cap.** Two more Premium seats would compute to $560 USD, but the pool is capped, so the team receives $500 USD.

**Shrinking.** If the team later removes seats, they stay on the plan until it renews, after which the credit might drop.